To use Claude without paying, a person needs an email address and must be in a supported location. Signing up at claude.ai with that address gives access to the free version of Claude. This is the option Anthropic points to for people who ask about a free or discounted Max plan, since the paid individual plans carry no standing discounts.